Marcus, an engineering manager, wants to know how much of his organization's Claude Code activity comes from people tagging Claude in channels. So far he has been guessing by matching timestamps in the monitoring data against channel messages.

Claude Code's OpenTelemetry export can label this directly. Setting `OTEL_METRICS_INCLUDE_ENTRYPOINT=true` makes metrics and events carry `app.entrypoint`, an attribute describing how the session was launched. For Claude Tag sessions its value is `claude-in-slack`. The variable defaults to false, which is why Marcus hasn't seen the attribute.

Placement matters. Server-managed settings don't configure Claude Tag sessions, so the variable goes with the other `OTEL_*` variables in the environment variables of the shared, Anthropic-hosted cloud environment that is the organization's default or pinned to the channel. Marcus then filters on `app.entrypoint` equal to `claude-in-slack`.